A temporary census support office has wrapped up, and its Claude workspace still sits in Raymond's list. He likes a tidy admin screen and has been hunting for a trash icon or a remove button beside its name.

He won't find one. In Claude for Government, an organization (a workspace with its own users, seats, spend caps and product settings) cannot be deleted from the tenant Organizations page. When one is no longer needed, the tenant administrator contacts Anthropic to have it deactivated. Raymond should look at who remains in it first, because users still in a deactivated organization are deactivated with it and cannot sign in, and reactivating the organization later does not necessarily reactivate them. A routing rule on the Identity and access page can move people to another organization.